**Sizing a metrics label for how responses end**

*I'm adding a metric that tags each Claude API Messages response by how it ended. Which field holds that, and how many distinct values should I plan for? TypeScript, `@anthropic-ai/sdk`.*

Tag on `response.stop_reason` and plan for seven values:

- `end_turn`: Claude finished naturally.
- `max_tokens`: generation hit the `max_tokens` limit.
- `stop_sequence`: a custom stop sequence was hit.
- `tool_use`: Claude wants to call a tool.
- `pause_turn`: the model paused and can be resumed, which happens in agentic flows.
- `refusal`: Claude refused for safety reasons, with more in `stop_details`.
- `schema_enforcement_failed`: the output never matched your schema.

Each value calls for different handling, so keep them as separate labels instead of folding them into success and failure.